**Q: Can't I grade everything in my Claude app's eval with string matching? It costs nothing.**

Only where the output is constrained. A programmatic check, meaning code that tests the output, is deterministic and free. Its forms include exact match, contains-substring, JSON validating against a schema, a classification label from a fixed set, code compiling and a test passing. These work when the answer is a number, a label from a closed set, structured data or a pass/fail, because the check then measures the answer and not the wording.

Free-form prose is different. When many phrasings are valid, string matching becomes brittle and ends up grading the phrasing. For those outputs, use a judge: a model call that reads the output and assesses it.